**Q: My requests all succeed after compacting, so my history swap must be correct, right?**

Success doesn't prove it. With on-demand compaction (the Claude API beta under header `compact-2026-09-04`, where a signed `compaction` block replaces the messages it summarizes), two swap mistakes can pass without an error.

The first is leaving the block out of a later request, in which case Claude receives no summary. The second is leaving summarized messages after the block. The API passes every message after the block to Claude unchanged, so Claude gets those messages again.

The 400 error `compaction_block_misplaced` covers a different case, summarized messages in front of the block. Verify in your own code that each later request starts with one block and contains none of the summarized messages.